**We set Slack defaults for the whole organization, and I'd like Terraform to show what is actually in force in one workspace rather than only what that workspace has saved. How do I do that with the Anthropic provider?**

Set `include_inherited = true` on the `anthropic_beta_claude_tag_slack_workspace` data source:

```hcl
data "anthropic_beta_claude_tag_slack_workspace" "example" {
  find_one_by = {
    slack_workspace_id = "T0123ABCD"
  }
  include_inherited = true
}
```

With `true`, `settings` holds what applies in the workspace once the organization's Slack defaults are taken into account, and every member of `sources` names the level that a value comes from. When `include_inherited` is `false` or left out, `settings` holds only what the workspace itself stores.